A technical writer named Oyelaran maintains an internal list of the vendor documentation that his company's developers rely on. Each entry records who holds the rights to the material and which terms apply. For the Claude Code documentation he had typed a placeholder of "Anthropic?" and left the terms column empty.

The copyright notice in the Claude Code documentation settles both cells. It names Anthropic PBC as the rights holder, with all rights reserved, and says that use is subject to the applicable Anthropic Terms of Service. The exact wording is:

```
© Anthropic PBC. All rights reserved. Use is subject to applicable Anthropic Terms of Service.
```

For Claude Code itself, Team, Enterprise, and Claude API users fall under the Commercial Terms of Service, while Free, Pro, Max, and Ultra users fall under the Consumer Terms of Service.